**Member caps on Claude Enterprise grants**

A member cap is a limit that some grants (programs Anthropic issues to a Claude Enterprise organization) carry; not every grant has one. When a role would go over it, the role editor warns: "This role will exceed the member cap of … for the … grant. Everyone in this role will lose access until the member cap is restored." To fix this, reduce the members in the groups of the roles that have this grant.